**I planned to send a "workflow started" Slack message on every `workflow_run.status_running` from Claude Managed Agents. Any pitfalls?**

You would risk duplicates. With dynamic workflows turned on in Claude Managed Agents (beta), this event is sent when a run starts and again when the run resumes after a pause at the session's budget. Deduplicate on `workflow_run_id` if you want one message per run.

Three timing details matter as well. The start can come a while after `workflow_run.created`. A run that is idle from the start might get `workflow_run.status_idle` first, so running is not always the first status you see. And a resume after an interrupt might not send the running event at all, so it can't catch every resume.